**Federation issuers in the Claude API**

An organization that uses the Claude API can register an identity provider (IdP) that lives outside Anthropic and declare that it trusts that provider. The record of that registration is called a federation issuer. It names an external OIDC (OpenID Connect) identity provider that the organization trusts for the jwt-bearer grant defined in RFC 7523, a grant built around a JSON Web Token (JWT).

One rule ties the record to the tokens. A JWT carries an `iss` claim, and the federation issuer carries an `issuer_url` field. The `issuer_url` must match the `iss` claim exactly, so a value that merely resembles the claim does not satisfy the requirement.

GitHub Actions is a concrete case. Registered as a federation issuer, it appears with these values, shown here as an excerpt of the full object:

```json
{
  "name": "github-actions",
  "issuer_url": "https://token.actions.githubusercontent.com",
  "type": "federation_issuer"
}
```

For this record, the JWT's `iss` claim has to read `https://token.actions.githubusercontent.com`.

To read one issuer, call Get Federation Issuer, which belongs to the beta organization endpoints of the Claude API:

```
GET /v1/organizations/federation_issuers/{federation_issuer_id}
```

The call looks up a single issuer by its ID and returns it as a `BetaFederationIssuer` object, the API's representation of a registered external OIDC identity provider. The caller needs an OAuth access token with the `org:admin` scope, because this endpoint does not accept Admin API keys.